Refresh tokens that are still valid can be refused and later start working again. In the beta for signing in with Claude, this happens when **Offline access** is off on the app's **Permissions** tab and is then turned back on. Since a failed client assertion gives an identical result, consider both causes when troubleshooting. The error that a refresh returns in either case is `invalid_client`.